**Q: I've worked in lending for years and keep hearing "agentic AI." My understanding is that it means the system does the work instead of only answering my questions. Is that how Anthropic uses the term?**

Yes. Anthropic's guide "Claude for the financial industry" describes agentic AI as "systems that act on the work, not just answer questions about it." The guide places this in a longer pattern. Across trading, underwriting, lending, and advising, it says, the financial industry has historically been fast to adopt any technology that offers an edge in research and productivity. In Anthropic's view, the technology filling that role today is agentic AI. The guide cites a 2026 NVIDIA survey in which 42% of financial services firms were using or assessing it.